Engineers picking up content and design, product managers writing a lot of code, and nontraditional coders doing more engineering marked a departure from fixed roles in which engineers write code, PMs plan and designers design. Claude and AI drove this blurring of roles, in the view of Fiona Fung. She was describing the Claude Code team, for which she is Director of Engineering, at Code w/ Claude SF 2026.